A team's CI workflow may be able to manage resources in its Claude API workspace with Terraform while being unable to touch the workspace, service account, issuer or rule that set it up. Those four are organization resources in the Anthropic Terraform provider. This boundary is what a workflow gets when its federation rule sets `oauth_scope` to `workspace:developer`.